A tech lead wants to give Claude Code a few firm constraints as separate files. After adding several, he notices they are present even when a colleague is only fixing documentation.

These files are rules: markdown files in `.claude/rules/` that give Claude specific constraints or conventions, such as requiring all API handlers to validate input with Zod. Anthropic's June 18, 2026 article on steering Claude Code explains that unscoped rules behave like CLAUDE.md. They always load at session start, and they are re-injected when the conversation is compacted.

That persistence has a price. Anthropic notes that an unscoped rule can waste tokens by loading context even when it isn't relevant to the task at hand. For a rule that concerns only some files, the tech lead can add a `paths` field so it loads only when matching files are touched.